**I'm testing how my MCP server rejects under-scoped calls, but the web MCP Inspector keeps popping up a permissions dialog. How do I just see the 403?**

Change that server's **Insufficient-scope response** setting. It can turn step-up off, so the `403` surfaces as an error instead. The setting is per server.

The dialog you are seeing is step-up authorization, which starts when a request needs scopes the current token doesn't carry. In the MCP Inspector web client it opens **Additional permissions required**, lists the scopes, and waits for you to confirm with **Authorize**.

A different prompt appears when the token has expired or been revoked. That case is re-authorization, and the web client signals it with a **Re-authentication required** banner.